**Customize > Connectors: connecting Slack**

**Customize** is the claude.ai page that holds a person's connectors, skills, and plugins. Its **Connectors** area, at claude.ai/customize/connectors, is where a member links the Slack connector, the Team and Enterprise feature that lets Claude search a Slack workspace. The member finds **Slack** and selects **Connect**. A successful connection turns that button into **Disconnect**. This step follows an Owner enabling the connector for the organization.